**Editing an add-on without starting over**

Noor and Felix are tuning the instructions inside an add-on that their two Claude Agent SDK agents share. Hers is written in TypeScript and his in Python. After every small edit, both of them end the session and start a new one to see the effect.

Reloading removes that step. The add-on is a plugin, and a change to a plugin's skills, commands, agents, or hooks can be applied without starting a new session. The method depends on the language. In the TypeScript Agent SDK, Noor calls `reloadPlugins()` on the `Query` object that `query()` returned, named `q` here:

```typescript
await q.reloadPlugins();
```

The Python Agent SDK exposes no equivalent method. Felix sends a command as a prompt in the running session instead:

```text
/reload-plugins
```